The cheapest route that can see a change is the measuring rule for single changes in a measured latency search, where many speed changes to a Claude API workload are weighed on an eval. The route may be the timing of one request or a size worked out from logs. Those two routes show seconds and nothing about quality. A change measured by either must therefore still face the eval once, inside a combination of changes switched on together or in the later step that removes each kept change once.